**I'm new to this codebase. It manages Agent Skills through the Anthropic Python SDK's `client.beta.skills`, and I've been told to "get us onto the stable API." Where does that start?**

It starts with the header. Your requests must stop sending `anthropic-beta: skills-2025-10-02`, the flag that selects the Skills API's beta response shapes. With the SDK, you do that by calling `client.skills` wherever the code calls `client.beta.skills`.

Leaving the calls on `client.beta.skills` is an option only if your SDK release no longer sends that header, which for Python means 1.2.0 or later. Older releases attach it from the beta namespace automatically, even when you pass no beta names, so an empty beta list does not get you off it. Review your delete calls in the same change, because without the header deleting a Skill also deletes all of its versions.